**Won't `fallbacks: "default"` pick a newer model for my schema request?**

*I request `claude-opus-5-5` with a schema, using the Claude API's server-side fallback beta. I expected default routing to reach any model, but the refusal came back.*

For a request with a schema whose requested model is Claude 5.5 or earlier, `fallbacks: "default"` skips models later than Claude 5.5. The refusal can stand as a result.

The only way to reach a later model from such a request is to list it in `fallbacks` yourself. That attempt follows the later model's rules, so in rare cases it stops with `schema_enforcement_failed`, which your code should handle. Listing a later model also returns a 400 error if the request has a strict server tool other than code execution.